**Drafting a letter of inquiry or proposal with Claude for Nonprofits**

*I've written grants for fifteen years. Which skill drafts proposals, what does it build from, and how far can I trust its numbers?*

That's /grant-proposal-writing, a Claude for Nonprofits skill used in Claude Cowork. It drafts either a letter of inquiry or a proposal. Give it three kinds of material: the funder's application guidelines, one or two of your past proposals, and your latest outcomes report. Claude bases the draft on those documents. As for the numbers, verify them all. Claude can make mistakes, so compare every figure in the draft with the source Claude cites for it and make sure the two match.